## `BetaNodeFilePolicy`

`BetaNodeFilePolicy` is the `filePolicy` that the Anthropic TypeScript SDK ships for its beta browser toolset (`browser_toolset_20260801`). A `filePolicy` is the check that runs on `file_upload` calls before they reach the driver. This class judges paths on the machine that runs the SDK, not inside the browser's environment, so the upload roots must be mounted at the same path in the browser's container.

```ts
import { BetaNodeFilePolicy } from '@anthropic-ai/sdk/helpers/beta/toolsets/node';
```